A telehealth company has a Business Associate Agreement (BAA) with Anthropic and Legacy Zero Data Retention (ZDR). It wants new safeguards for an internal coding assistant and needs to know where that tool and its patient-facing workloads should live.

With a BAA and Legacy ZDR, Enterprise Frontier Safeguards (EFS, in beta) runs in a new organization on Claude Platform. The company contacts its Anthropic account team about that organization before accepting the terms. Workloads with protected health information (PHI) depend on the BAA. If its coverage relies on Legacy ZDR, they run in the Legacy ZDR workspace, inside an organization without the no-PHI record (Anthropic's record that an organization processes no PHI). Otherwise they go in a separate organization with HIPAA readiness on. The HIPAA Implementation Guide at trust.anthropic.com/resources helps check what the BAA covers.